**Example handoff output of the `zoom-general` router**

The routing reference for `zoom-general`, a skill in the partner-built Zoom plugin (anthropics/knowledge-work-plugins), includes an illustrative sample of the router's JSON output. It shows a query carrying meeting-embed, REST API and webhook signals, where a signal is an intent detected from keywords in the prompt. The sample names `zoom-meeting-sdk` as primary skill and chains three others, with confidence 0.9 and no clarifying questions. An excerpt:

```json
{
  "primarySkill": "zoom-meeting-sdk",
  "chainedSkills": ["zoom-oauth", "zoom-rest-api", "zoom-webhooks"],
  "confidence": 0.9,
  "needsClarification": []
}
```